**I raised the budget on my deployment while a run was in progress, and that session still seems stuck on the old limit. Bug?**

That's the expected behavior. A scheduled deployment in Claude Managed Agents (beta) copies its `budget` cap onto a session at the moment it starts that session. Changing the deployment's budget therefore affects only runs started afterward, and a session that's already running keeps the cap it began with.

For example, if a run began under a `"2000"` cap ($20, since amounts are in cents) and you then update the deployment to `"5000"` ($50), the active session stays at `"2000"` while later runs get `"5000"`. To adjust the limit on the in-progress run, change the cap through the session itself.